**My FileChanged hook keeps triggering itself**

*I wrote a Claude Code FileChanged hook that strips Windows line endings with `perl -i`, and now it runs endlessly, even once the file is clean. How do I stop it?*

Claude Code reruns a FileChanged hook after every rewrite of the watched file, and `perl -i` rewrites the file even when it substitutes nothing. A missing or loose guard thus produces an infinite loop. Test for precisely what you remove, here a carriage return at the end of a line:

```bash
#!/bin/bash
FILE=$(jq -r .file_path)
if grep -q $'\r$' "$FILE"; then
  perl -pi -e 's/\r$//' "$FILE"
fi
```

After one normalization, the follow-up run finds no match and exits without touching the file. To verify, ask Claude to append a CRLF line using a `Bash` command, and the file should end up with LF endings.